**A link that opens Claude Code with a prompt and a repository ready**

Someone who wants the Claude Code cloud session form to appear with "Fix the login bug" typed in and `acme/webapp` chosen can use this link:

```text
https://claude.ai/code?prompt=Fix%20the%20login%20bug&repositories=acme/webapp
```

The text travels in the `prompt` query parameter and the `owner/repo` slug in `repositories`. Each `%20` stands for a space, because the values of claude.ai/code pre-fill parameters must all be URL-encoded.